List Bundles, a call in the Claude Tag API (beta, available to Claude Enterprise organizations only), returns Claude Tag Bundles, which are named sets of access such as connectors and repositories. It doesn't return all of them. The API leaves out Bundles that Claude Tag itself manages, for example one that Claude Tag creates for a channel. An audit that iterates over the listed Bundles and their targets therefore never reaches those managed Bundles.